The incident tracker for a recruiting platform shows two tickets for one investigation request from Anthropic. The first appeared when the request arrived, and the second appeared after the team had already answered. Tickets come from an Amazon EventBridge rule that fires on writes to the bucket.

The duplicate comes from how Enterprise Frontier Safeguards (beta) handles a Safety Case, its request to investigate a set of messages. Anthropic can overwrite the file at `review-cases/<id>.json` in your Amazon S3 Case bucket, for example when the Safety Case closes. The rule can therefore match the same file more than once.

A match alone doesn't show that a case is new. Have the handler read `status` in the file: `status.type` is either `open` or `closed`. An open file contains this field:

```json
"status": { "type": "open" }
```